Customer reviews of a car-wash chain get draft replies from an overnight job. The company manages its machine identities in Okta, and the developer wants the job to use that identity to call Claude, holding only a credential that expires quickly.

Workload Identity Federation (WIF) with Okta fits. The job is registered in Okta as a service application. It requests a token through the OAuth 2.0 `client_credentials` grant, typically authenticating with `private_key_jwt` so that no shared secret is stored. Okta returns a signed JSON Web Token (JWT) from a custom authorization server. The job exchanges that JWT with Anthropic for a short-lived access token and calls the Claude API with it.

Two connections have to work from wherever the job runs: it must be able to request a token from Okta's `/v1/token` endpoint, and it must be able to reach `api.anthropic.com`.